The stored call record of a Claude Managed Agents client (beta) is the durable list of custom tool call IDs it has started, with their outputs. A call found in it is never started again. The C# client answers it in one of two ways: it resends the saved output, or it sends an error result stating that the outcome is unknown. The second option looks like this, with `events` set to `client.Beta.Sessions.Events`:

```csharp
await events.Send(session.ID, new()
{
    Events = [new BetaManagedAgentsUserCustomToolResultEventParams
    {
        CustomToolUseID = call.ID,
        Content = [new BetaManagedAgentsTextBlock { Text = $"{call.Name}: outcome unknown" }],
        IsError = true,
    }],
});
```